Dependencies are in place for a garden-center plant advice kiosk written in Java, and the remaining question is how to make the client talk to AWS. In the Anthropic Java SDK, the developer selects Amazon Bedrock by passing `BedrockBackend.fromEnv()` to the client builder, then sends requests through `client.messages().create(params)` with a Bedrock model ID, here the one for Claude Opus 4.6.

```java
import com.anthropic.client.AnthropicClient;
import com.anthropic.client.okhttp.AnthropicOkHttpClient;
import com.anthropic.bedrock.backends.BedrockBackend;
import com.anthropic.models.messages.MessageCreateParams;
import com.anthropic.models.messages.Message;

void main() {
    AnthropicClient client = AnthropicOkHttpClient.builder()
        .backend(BedrockBackend.fromEnv())
        .build();

    MessageCreateParams params = MessageCreateParams.builder()
        .model("global.anthropic.claude-opus-4-6-v1")
        .maxTokens(1024L)
        .addUserMessage("How often should I water basil?")
        .build();

    Message response = client.messages().create(params);
    response.content().stream()
        .flatMap(block -> block.text().stream())
        .forEach(textBlock -> IO.println(textBlock.text()));
}
```

The code prints each text block of the reply. Both `anthropic-java` and `anthropic-java-bedrock` should stay on major version 2, because Claude models numbered 4.6 or lower don't support API version `2026-10-21` on Bedrock, and the latest SDK sends it by default.